Is a notice from Anthropic about particular investigations or about everyone? In Enterprise Frontier Safeguards (beta), listed Safety Case IDs mean particular cases, and `[]` means the whole organization. The accompanying text, whether request, warning, or question, is capped at 2,000 characters and contains no quotation from a Transcript (a readable message copy). In a Safety Notice, the list is `case_ids` and the text is `message`. An organization-level notice has:

```json
"case_ids": []
```